When a tool on a Python MCP server could produce a large set of results, it should offer filtering options, and it should paginate properly wherever pagination applies. A developer verifies both points before finalizing the server. They are listed as Code Quality items in the Quality Checklist of the Python MCP Server Implementation Guide, which ships with the mcp-builder skill in Anthropic's anthropics/skills repository.